**Briefing: what CRED reported from using Claude**

**The company.** CRED operates a financial technology platform in India that serves over 15 million users. Through it, customers manage credit cards, follow their credit scores, monitor financial activity and collect rewards for timely payments.

**The headline results.** Anthropic's customer story on CRED says that the company used Claude across its software development lifecycle and lists four outcomes:

- Execution speed for delivering features and fixes was 2x faster.
- Test coverage across existing codebases increased by 10%.
- Testing and observability coverage became greater.
- Previously lower-priority initiatives were delivered independently, end to end.

**The change in ownership.** The story presents the fourth outcome as perhaps the most significant. It concerns Claude Code, Anthropic's command line tool that lets developers hand off coding tasks from their terminal. The CRED team said: "Claude Code has empowered team members to independently drive projects end-to-end." The team added that initiatives previously lower on the priority list were being taken up and completed faster, which accelerated delivery of work that might have remained on hold.

**The stated next step.** CRED described a goal that it called agentic execution. The team put it this way: "Next, our goal is to move toward agentic execution, where developers primarily focus on reviewing pull requests while Claude Code takes on the bulk of coding and testing." This was a plan at the time of the story and not a reported result.